**Q: Quick check: through Addepar's Claude connector I can look at a household's asset allocation and performance, not only a list of positions. Correct?**

Correct. Addepar MCP, the connector that brings a firm's Addepar portfolio data into Claude, supports four kinds of household analysis named in its Claude marketplace listing: holdings, market value, asset allocation and performance. An adviser could ask Claude what a household holds and what those holdings are worth, then follow up on how the money is allocated across asset types and how the portfolio has performed. The questions are asked in plain language, and the listing says the answers are grounded in the firm's Addepar data.